A 30-minute lifetime is too short for a file stored with the Claude Files API, and a six-month lifetime is too long. The shortest expiry allowed is 1 hour (3,600 seconds) and the longest is 90 days (7,776,000 seconds), both counted from the moment of upload. Fractions of a second are not accepted, and there is no extending or shortening the period later. The upload parameter subject to these bounds is `expires_in_seconds`.